**Q: Our admin tooling is all Ruby, and I'd love to handle Claude Code managed settings from it. Does Anthropic's SDK support that yet?**

It does. Anthropic Ruby SDK 2.11.0, released on 2026-11-19, added Claude Code managed settings to the Admin API. Install anthropic-sdk-ruby 2.11.0 or later to work with them.

The same release added the `sandbox_egress_restricted` error to Admin API plugin methods. If your tooling also calls those plugin methods, include that error in the cases you handle. Those two additions, the managed settings and the plugin method error, were the features of version 2.11.0.